**Fetching Managed Agents sessions from Bedrock in one shell command**

With `AWS_REGION`, `AWS_ACCESS_KEY_ID`, `AWS_SECRET_ACCESS_KEY` and `AWS_SESSION_TOKEN` set in a shell, a single command retrieves Claude Managed Agents sessions from Amazon Bedrock. It combines the regional URL, two Anthropic headers, AWS Signature Version 4 signing and the session token header:

```bash
curl https://bedrock.$AWS_REGION.amazonaws.com/anthropic/v1/sessions \
    -H 'anthropic-version: 2026-10-21' \
    -H 'anthropic-beta: managed-agents-2026-04-01' \
    --aws-sigv4 "aws:amz:$AWS_REGION:bedrock" \
    --user "$AWS_ACCESS_KEY_ID:$AWS_SECRET_ACCESS_KEY" \
    -H "x-amz-security-token: $AWS_SESSION_TOKEN"
```

The region appears twice, once in the hostname and once in the signing string. The operation being called is the beta List Sessions (Amazon Bedrock) endpoint.